**Got this from a Claude Managed Agents session. "Idle" sounds like finished. Is it?**

```json
{
  "type": "session.thread_status_idle",
  "id": "sevt_01ABC...",
  "session_thread_id": "sthr_01DEF...",
  "agent_name": "code-reviewer",
  "stop_reason": {
    "type": "requires_action",
    "event_ids": ["sevt_01XYZ..."]
  }
}
```

Not here. In the Managed Agents beta, `session.thread_status_idle` says a thread's agent is awaiting input, and `stop_reason` gives the reason. A type of `requires_action` means the thread is waiting on your client, for example for a tool permission or a custom tool result. The waiting subagent is `code-reviewer`, working in thread `sthr_01DEF...`, and `event_ids` lists the calls you must answer, in this case `sevt_01XYZ...`. Be aware that this idle event can arrive on the primary stream before the listed calls' own events do.